**One app, four export buttons**

Picture a tool whose users can request slides, a spreadsheet, a Word file or a PDF from Claude. Anthropic manages a pre-built Agent Skill for each of those formats in the Claude API, so the app needs only a lookup from format to identifier. In Python, where `choice` holds the format that the user picked:

```python
ids = {"slides": "pptx", "spreadsheet": "xlsx", "word": "docx", "pdf": "pdf"}
container = {
    "skills": [{"type": "anthropic", "skill_id": ids[choice], "version": "latest"}]
}
```

The looked-up identifier fills `skill_id` in the Messages API's `container.skills` entry.